**Self-test: stopping sessions on self-hosted Managed Agents workers**

Answer each item before reading its solution. The subject is Claude Managed Agents with self-hosted workers, where a work item is the queue entry a worker handles for a session.

**1.** You send `POST /v1/environments/{environment_id}/work/{work_id}/stop` with default options. Which state does the work item enter first?

*Solution.* It enters `stopping`. The change to `stopped` comes later, once the worker has noticed the request on its next lease heartbeat, canceled the tool calls in flight for that session, and confirmed the shutdown.

**2.** A colleague adds `force: true`, hoping a running tool call will end faster. Will it?

*Solution.* No. Forcing marks the item `stopped` at once and drops the wait for confirmation. The worker still finds out at its next heartbeat, exactly as in the default mode, so the tool call ends no earlier.

**3.** A Python SDK worker is running two synchronous custom tools defined with `@beta_tool` when the stop arrives. Does each get 150 seconds?

*Solution.* No, 150 seconds is the upper limit for all such calls together. The worker is unable to cancel these tools, so it waits. When the time is spent, it posts an error result for each call that has not finished and leaves the tool running.

**4.** Is this functionality generally available, and what removes a session's transcript?

*Solution.* It is in beta under the header `managed-agents-2026-04-01` on the Claude API, Claude Platform on AWS and Claude Models on Google Cloud (Anthropic managed). Sessions are stateful resources, and a transcript remains until you delete it. Managed Agents is not eligible for ZDR, with one exception: self-hosted Managed Agents under Legacy ZDR.